When subtotals fail to add up to a total that they should match, the reason has to be explained, and overlap between the parts is one example. Likewise, a metric that departs from the stakeholders' definition needs a note, the choice between an INNER and a LEFT JOIN must be appropriate, and counts must not have been inflated by a many-to-many join. All of these belong to the calculation checks in the pre-delivery QA checklist of the `/validate-data` skill, found in the data plugin of Anthropic's knowledge-work-plugins GitHub repository.